An engineering director has told his teams three quarters in a row to fix vulnerabilities faster, and the backlog hasn't moved. Michael Moore, Anthropic's Cybersecurity Lead, argues in "Seven security projects for defenders to start now" (December 18, 2026) that few organizations can meet short patch timelines by asking people to work faster. The process itself has to change. First, every asset and repository gets an owner, so findings route automatically. Second, work is prioritized by exploitation and reachability in the organization's own environment, using inputs like EPSS and SSVC rather than the CVSS score alone. Third, the organization agrees on classes of change that are pre-approved, such as OS updates, security fixes to dependencies, and base image rebuilds. Those changes then ship without slow processes like change boards.